The Models API answers questions about Claude Opus 5.5 from code. A developer uses it to query the model's limits and capabilities programmatically, in place of reading them from a reference table. It is the part of Claude Platform to reach for when software, not a person, needs that information about `claude-opus-5-5`, the legacy Opus model that remains available.